An editor plugin that Hamid maintains shows three menus from a Model Context Protocol (MCP) server: tools, prompts and resources. He refreshes all of them on a timer and would prefer a separate alert for each.

The `notifications` object of the `subscriptions/listen` RPC, from SEP-2575 ("Make MCP Stateless", Final, created 2025-06-18), maps directly onto his menus. It has three optional booleans. `toolsListChanged` requests `notifications/tools/list_changed`, `promptsListChanged` requests `notifications/prompts/list_changed`, and `resourcesListChanged` requests `notifications/resources/list_changed`. A fourth optional field, `resourceSubscriptions`, is a string array of resource URIs to watch for updates. For his three menus Hamid sends:

```json
"notifications": {
  "toolsListChanged": true,
  "promptsListChanged": true,
  "resourcesListChanged": true
}
```

The server's acknowledgment lists only the types it actually supports, so a menu whose type is omitted there gets no alerts.

The current MCP specification, rather than this historical proposal, holds the authoritative requirements.